**An older Claude Code build said my marketplace name impersonates Anthropic, which baffled me. A newer one complains about control characters. Which is it?**

If the newer build says `Marketplace name cannot contain control or bidirectional-formatting characters`, the name holds a character such as an escape or a newline. Before Claude Code v2.1.247, a marketplace name with such characters was reported only as `Marketplace name impersonates an official Anthropic/Claude marketplace`, which explains the older message.

`claude plugin validate` reports this as an error, and a plugin's name has a counterpart: `Plugin name cannot contain control or bidirectional-formatting characters`. In either case, remove the offending character from the `name` and validate again.